People who want to find, understand and manage their paper mail without leaving Claude can do so once that mail exists in digital form. LegalZoom Virtual Mail handles the digitizing, for both business and personal postal mail. The Claude Marketplace listing that brings this mail into Claude, for users who hold an account with the service, is called LZ Virtual Mail and carries the tagline "Manage your physical mail from anywhere."